**`client.init()` in Zoom Meeting SDK Web Component View**

`client.init()` sets up Component View, the embeddable, Promise-based option of the Zoom Meeting SDK for Web, and is called with `await`. Its single required option is `zoomAppRoot`, the container `HTMLElement`. Among the optional settings, `language` takes a value such as `'en-US'`, `debug` enables debug logging, `patchJsMedia` auto-applies media fixes, and `leaveOnPageUnload` cleans up on page unload. Those last three default to false. `enableHD` turns on 720p and `enableFullHD` turns on 1080p.

```javascript
await client.init({
  zoomAppRoot: HTMLElement,      // required
  language: string,
  debug: boolean,                // default: false
  patchJsMedia: boolean,         // default: false
  leaveOnPageUnload: boolean,    // default: false
  enableHD: boolean,             // 720p
  enableFullHD: boolean,         // 1080p
});
```